**Timeline: N26's adoption of Claude**

This timeline follows Anthropic's customer story about N26, a European digital bank, and its use of the AI assistant Claude. Only the starting year is dated. The later stages are given relative to it.

**2024: the work begins.** N26 started working with Claude in 2024, with a goal of 70% automation in targeted areas.

**Within the first year: breadth.** The bank integrated Claude into more than 15 internal applications, and its AI initiatives grew fivefold.

**One year after implementation: measured results.** According to Anthropic's account, N26 had automated up to 70% of tasks across targeted processes. It had also cut manual processing by up to 50% across specific processes. Both figures are upper bounds, and both apply to selected processes and not to the bank's work as a whole.

**At the time of the story: engineering support.** N26 was integrating Claude Code to support its engineering teams and boost productivity.

**Looking ahead: three areas of focus.** N26 named these priorities:

1. Scaling the automations that already existed.
2. Tackling more intricate customer interactions with advanced models and agentic capabilities.
3. Pursuing growth and engagement initiatives, among them rapid onboarding of new products and features and personalized, contextual insights for customers.

**Planned: newer Anthropic technology.** N26 planned to pioneer adoption of Anthropic's most advanced models and capabilities. The plan included new Claude versions and, for addressing complex scenarios, the Agent SDK. The story presents this adoption as an intention and reports no results from it.